**I'm building an Agent Skill that takes a spreadsheet and updates 50 fields in a PDF form. I figured Claude could write the values straight in. What could go wrong?**

Four things can go wrong when nothing checks the work: Claude might refer to fields that don't exist, produce values that conflict, skip required fields, or apply updates incorrectly.

The fix is plan-validate-execute, a pattern in which a script checks a structured plan before anything is changed. Have your Skill tell Claude to analyze the form and record the intended updates in an intermediate `changes.json` file. A validation script examines `changes.json` before the changes are applied to the PDF. Claude then executes the updates and verifies the result.